**Q: Insurance use case for Claude for Financial Services? Does it touch reserves?**

For insurance teams, Claude for Financial Services reviews actuarial workbooks and regulatory filings directly in Excel. Anthropic names three tasks that Claude performs there: it validates formulas, flags anomalies, and drafts the narratives that go into filings. Reserves stay under human authority, because the insurance team retains sign-off on them. An actuary can have Claude check a workbook's formulas and point out anything unusual, but approving the reserves is still the team's responsibility under Anthropic's description of this use case.